**Nudging an agent every turn without rewriting history**

A tool-using agent on the Claude API may need a short note each turn, such as a prompt to run tests. To keep prompt-cache reads, treat each note as permanent: add it as a text block following the `tool_result` blocks in the user message, and never remove it later. Old notes accumulate, but the cached prefix stays unchanged. Stripping last turn's note before the next request alters that prefix and invalidates the cache, which is the pattern called inject-then-delete.